**I was told a Claude for nonprofits rollout has to be organization-wide within a set number of weeks. We only want to start with one department. Are we doing it wrong?**

No, and there is no such deadline. Anthropic's guide for Claude for nonprofits admins says plainly that there's no "right" timeline for implementation. An organization can move quickly toward organization-wide adoption, or it can take a measured, department-specific approach like yours, and Anthropic supports both. The rollout framework has four phases (Foundation, Activation, Acceleration and Expansion), and it is self-paced, so you can work through them with a single department at the speed that suits your team.